The role removal test is the exception among the four configuration-change tests for a Keycloak realm that accepts workload authorization grants from a self-hosted Claude Managed Agents deployment. The other three can stop any agent, not just the test agent: changing the MCP server's URL in every scope's mapper, changing the **Custom audience mapping** value, and replacing the executor's claim name. Because of that reach, the tests that follow an upgrade are run while no agent works.